**Q: I turned off "Allow artifact connectors" in Claude Desktop on 3P, thinking it would disable interactive pages, but people can still open them. Is it broken?**

It is working as designed. "Allow artifact connectors" is the boolean managed-configuration key `artifactsConnectorsEnabled`, available since version 19.9903.0. It controls one thing: whether artifacts can call users' connectors. When it is off, an artifact still opens, and only its connector calls fail.

On a device, the key covers every live artifact, which is the name for those interactive pages. A page that pulls data through a connector will therefore load, but its calls will not succeed. To stop live artifacts altogether, turn off `liveArtifactsEnabled`, the key that keeps them from opening.